The local session messages endpoint of the Claude Enterprise Compliance API, `GET /v1/compliance/apps/sessions/local/{session_id}/messages`, returns transcripts as usual in organizations that use customer-managed encryption keys, with those transcripts encrypted under the customer's key. While the key is unusable, for example disabled, revoked, or unreachable, it responds 503 Service Unavailable for the affected pages in place of transcript content. Such messages are never labeled `not_captured`. Session listing and metadata retrieval keep working throughout.